**Has anyone at Salesforce itself commented on using Salesforce in Claude?**

Alexa Vignone, President and Chief Revenue Officer of Salesforce, has. Her comment on the plugin, which Anthropic built with Salesforce and released in beta, was: "With Salesforce in Claude, sellers can start the day with the pipeline review already done and the account history already there. That time goes straight back into customer conversations." In her view, then, the benefit is that sellers begin the day with pipeline review and account history prepared, leaving more time for customers. Anthropic said that 14,000 Salesforce sellers use the plugin in their work.